**Q: I need the same analysis done for four different groups, and none of them depends on the others. Should I chain the prompts?**

Chaining is meant for steps that build on earlier results, and yours don't. The better match is parallelization, which the December 2024 Claude Cookbook notebook "Basic workflows" describes as spreading independent subtasks over multiple LLMs so that they are processed concurrently.

The notebook's own Python example is close to your case: a stakeholder impact analysis. One prompt asking how market changes will affect a group is run against separate descriptions of customers, employees, investors and suppliers through a helper called `parallel`. Keep in mind that the helper is a sample showing the concept, not production code, and that these workflows trade cost or latency for potentially better performance.